**In what order do the PHP calls go for Claude Managed Agents? My draft script starts the session at the top and defines the assistant further down.**

Swap them. A session is a run of an agent, and that agent must exist before the session can start. The first call is therefore `$client->beta->agents->create()`, and `$client->beta->sessions->create` follows with the new agent's ID:

```php
$agent = $client->beta->agents->create(
    name: 'Release Notes Writer',
    model: 'claude-opus-5-6',
    system: 'You draft release notes from commit messages.',
);

$session = $client->beta->sessions->create(
    agent: $agent->id,
    environmentID: $environment->id,
);
```

Here `$environment` is an environment you created earlier. Agents persist, so in production you run the first step once during setup, store the ID, and repeat only the second step.